**Strict mode stayed quiet during a downgrade**

A developer deliberately alters an early message, sends the conversation to an older model that cannot read its Claude Fable 5.1 thinking blocks, and expects the Claude API to refuse. No refusal comes, and the only report is `model_binding_mismatch`. The altered message is still part of the history, hidden for this one request because unreadable blocks are dropped before edits are judged. Choosing `"error"` for `prefix_mismatch_behavior` does not change this outcome.